Getting past the 409 on a classic project (a claude.ai project that bundles chats) takes four moves in the Compliance API for Claude Enterprise:

1. Enumerate user IDs through List organization users.
2. List the project's chats with `GET /v1/compliance/apps/chats?user_ids[]={user_id}&project_ids[]={project_id}`. The project filter works only alongside one or more `user_ids[]` values.
3. Remove every chat with `DELETE /v1/compliance/apps/chats/{claude_chat_id}`, which cannot be undone, or move the chat out of the project from claude.ai.
4. Call Delete project again.